**Q: My understanding is that for the Bedrock Invoke API, the commerce-agents SDK runtimes need just one flag and pick up my normal AWS credentials. Correct?**

Yes. For the AWS Bedrock Invoke API, the one variable that the commerce-agents deployment guide lists as required for the Agent SDK runtimes is `CLAUDE_CODE_USE_BEDROCK=1`, and credentials come from the AWS standard chain. Watch the model string, though: on this target the model ids are inference-profile ids. `ANTHROPIC_BEDROCK_BASE_URL` is available as an optional setting. Put the variables in `options.env` on the options that `make_options()` returns, because the Claude Code CLI started by `claude-agent-sdk` selects the platform from its environment.